# Briefing: Debt, Coverage and Liquidity Metrics in the 3-statement-model Skill

**Scope.** This briefing covers the credit formulas in `formulas.md`, the reference file of the 3-statement-model skill in the model-builder agent plugin of Anthropic's `anthropics/financial-services` repository.

**Where debt comes from.** The debt schedule rolls the balance forward: beginning debt plus new borrowings minus repayments gives ending debt. Interest Expense is the average debt balance times the interest rate. To avoid circularity, the reference says to use the beginning balance, or to iterate if circular references are enabled.

**Debt measures.** Total Debt adds the Current Portion of Debt to Long-Term Debt. Net Debt is Total Debt less Cash.

**The earnings base.** Several ratios use EBITDA, defined as EBIT + D&A or, alternatively, Gross Profit − OpEx. EBITDA Margin % divides that figure by Net Revenue, as do the gross, EBIT and net income margins with their own profit lines.

**Leverage and coverage.**

```
Total Debt / EBITDA   = Total Debt / EBITDA (from IS)
Net Debt / EBITDA     = Net Debt / EBITDA (from IS)
Interest Coverage     = EBITDA / Interest Expense (from IS)
Net Int Exp % Debt    = Net Interest Expense / Long-Term Debt
Debt / Total Cap      = Total Debt / (Total Debt + Total Equity)
Debt / Equity         = Total Debt / Total Equity
```

"IS" stands for the income statement. Net Int Exp % Debt is measured against Long-Term Debt, while Debt / Total Cap and Debt / Equity use Total Debt.

**Liquidity.** The Current Ratio divides Total Current Assets by Total Current Liabilities. The Quick Ratio keeps that denominator and removes Inventory from current assets first.